**We found the `computer-toolset` folder in claude-quickstarts and it works on my laptop. Can we deploy it as our desktop driver?**

It isn't meant for that. The `computer-toolset` example in the claude-quickstarts repository is a minimal driver, written in both Python and TypeScript, that controls a desktop over VNC, and it isn't production code. Read it as a reference for writing your own driver.

A driver is the class that carries out Claude's screenshot, mouse, and keyboard calls for the computer toolset, which is in beta in the Claude Python and TypeScript SDKs. The recommended starting point is a driver from a partner. If you build your own, subclass `BetaAbstractComputerToolset20260801` and use the VNC example to see how the tool methods fit together.